A dependency-audit service has a config file full of decisions made for Claude Mythos 5: a reasoning depth picked from old tests, latency alarms, a cost forecast and a long system prompt. The engineer upgrading to Claude Mythos 5.2 would like to carry it over untouched.

Three reviews belong in the migration. First, repeat the effort sweep, comparing results across effort levels, the parameter that controls how deeply the model thinks. Claude Mythos 5.2 supports all five levels and defaults to `high`. Second, measure new cost and latency baselines. Prices alone have changed, from $10 and $50 USD per million input and output tokens to $8 and $40. Third, check the system prompts, skills and other instructions being carried over against Anthropic's guidance titled "Review prompts and harnesses designed for earlier models".